**The reasoning behind three rules of a Claude API latency search**

A measured latency search tests many speed changes on an eval in stages, because crossing every lever with every other is unaffordable. Three of its rules are easy to get backward.

**Compare with the baseline, not the running total.** Caching is settled first, and model, effort and thinking are swept together. Each remaining lever then receives one measurement, in the workload profile's order and by the cheapest route that can register it. Stacking accepted changes along the way would let the sequence of tests determine which levers look useful, so each one faces the baseline, the current setup.

**Judge a change by its own job.** For most changes, "kept" status means the wait on the chosen metric got shorter. A change that is a limit answers to another standard: quality must hold, and the verdict records the number of tasks the limit ended along with the worst case that now applies.

**Under budget pressure, give up changes before configurations.** Later, combinations (sets of changes switched on together) run on the configurations (model, effort and thinking choices) that survived the sweep. When the money for measuring cannot cover all of those runs, the cuts follow this order:

1. Shorten the list of changes. Retain the ones whose measured effects were largest, and also any change that shifted the second wait, the additional wait tracked beside the chosen one.
2. Then shorten the list of configurations. Retain the best candidate for each of the search's two results: the best at no more than today's cost per task, and the best within the cost limit.